Late in the grading period, an English teacher named Tom notices that he has handed more and more work to AI. He once felt sure he would write comments on personal essays himself, but he never put that rule into words, and on a tired Sunday night it slipped.

Claude Academy's AI Fluency for K-12 Educators course speaks to this drift. In the lesson "AI's constitution, pedagogy, and you," a key takeaway advises educators to be clear about what they will and won't do with AI, because stated values help them hold their non-negotiables, the lines they refuse to cross. The lesson has Tom write a personal AI value document with Intentions, Principles, and Boundaries sections. It captures the 2–3 rules he wants to hold himself to and the one kind of work he will always do himself.